Tone calibration is one of the system-prompt settings to experiment with in the customer-support breakout of Anthropic's agent-sdk-workshop repository. It concerns how the support agent's replies relate to the way a customer writes. The breakout offers two contrasting example instructions: "Match the customer's energy" and "always professional regardless of customer tone". Participants can try either wording in the system prompt and compare the replies.